Before normalization of a data pack's figures is finished, four tests are run. Subtotals must sum correctly, confirmed using formulas; the balance sheet must balance; cash flow must tie to the changes in the balance sheet; and numbers must agree from one tab to another. A discrepancy is to be flagged so it can be investigated. These tests form the data integrity check ending Phase 2 of the datapack-builder skill in the anthropics/financial-services investment-banking plugin.